A chat application on Claude Sonnet 5.5 makes users wait longer for the reply to begin as effort, the model's main thinking control, goes up. Latency-sensitive products therefore start at `medium` or `low` and go higher if quality requires it. For an agent that writes code or chains tool calls, `medium` suits well-specified tasks, and harder or longer tasks justify `high`. Workloads that are neither agentic nor latency-sensitive start at the Claude API's default level, which is `high`.